# Optional parameters in Claude Agent SDK custom tools

A custom tool in the Claude Agent SDK is a function that Claude can call during a conversation. It has a name, a description, an input schema that declares its arguments, and a handler, the async function that runs on each call. Making a parameter optional touches two of those parts. The schema declares the parameter optional so that Claude may omit it, and the handler applies the default value when it is missing.

**TypeScript.** Input schemas are written with Zod, and adding `.optional()` to a field lets Claude leave it out:

```typescript
// Schema field
hours: z.number().int().min(1).max(24).optional().describe("How many hours of forecast to return")

// Inside the handler
const hours = args.hours ?? 12;
```

The default of 12 appears only in the handler.

**Python.** The `@tool` decorator accepts a simple dict that maps names to types, such as `{"latitude": float}`, but that form requires every key. An optional parameter calls for the full JSON Schema form instead. The parameter is described under `properties` and left out of the `required` list, and the handler reads it with `args.get()`:

```python
hours = args.get("hours", 12)
```

Python developers who want a typed schema with optional keys use a TypedDict class.

| SDK language | In the schema | In the handler |
| :- | :- | :- |
| TypeScript | `.optional()` on the Zod field | `args.hours ?? 12` |
| Python | JSON Schema with the key absent from `required` | `args.get("hours", 12)` |